The memory tool, which lets Claude store and retrieve information across conversations in memory files, is eligible for HIPAA readiness on Claude Platform. Its HIPAA status is simply Eligible, and no additional HIPAA details or restrictions are listed for it. The tool's zero data retention status differs in this respect, since that one notes that restrictions apply to Covered Models.